**Two ways to automate in Claude Code**

Priyanka builds mobile apps and has two chores she wants Claude Code to take over. One is running a check script after each tool action. The other is walking through her notes on reviewing pull requests. She assumed one mechanism would cover both, but they fit different features.

The script belongs in a hook. A hook runs a shell command, HTTP request, MCP tool call, LLM prompt, or subagent when Claude Code reaches a lifecycle event such as `PostToolUse` or `SessionStart`. It fires on that event without Claude deciding to run it.

Her review notes belong in a skill, a markdown file of instructions that Claude reads and follows. A skill starts when she types `/<name>` or when Claude matches the skill's description to her task. Because Claude interprets the instructions, the outcome can vary.